**Q: What writing style is the teacher guide supposed to use in Anthropic's math check skill?**

The `k12-check-for-understanding` skill tells Claude to write the teacher guide's prose fields as teacher notes, not as assessment specs. That instruction comes with concrete rules. Each sentence carries one thought and stays under about 35 words. The student is the subject of the sentence. The plain phrase comes first, and the technical term follows it in parentheses.

The skill's own example shows the last rule in the phrase "the total number of equal parts (denominator)". The everyday description leads, and the word "denominator" comes after it in parentheses rather than opening the phrase.